Two jobs hold up a 3D-printing shop's quoting assistant. One slices a model file with a synchronous library that keeps a thread busy. The other waits for the owner to tap "approve" on her phone. During either wait, the Rust program shows nothing new from the agent.

The assistant is a Claude Managed Agents session (beta), and the basic Rust SDK loop that reads its event stream handles one call at a time. The fix is to take both jobs out of the loop:

- The approval wait is async, so it goes into `tokio::spawn`, which sends `user_tool_confirmation` once the owner decides.
- The slicer is blocking code, so it goes into `spawn_blocking`, and its output is sent with `user_custom_tool_result`.

The loop then returns to `stream.try_next()` right away. The ordering still matters: a custom tool call that needed approval runs only after the server echoes the confirmation.